**I want to block all plugin MCP servers with an empty allowlist. I was told the Claude Desktop Setup window can't produce an empty list. Still the case?**

No. Since Claude Desktop v2.2553.0 (2026-09-17), the Setup window for third-party (3P) deployments can author an empty list for two keys, `allowedPluginMcpServers` and `allowedWorkspaceFolders`. The first is the one you need. When `allowedPluginMcpServers` is set, Cowork, Chat and Code sessions connect only plugin MCP servers whose URL matches an entry, so an empty list allows none. Servers in `managedMcpServers` and organization plugins are outside that limit and still connect. Setting the key also stops the app from starting plugin MCP servers on the device, except for organization plugins.